Sandbox-per-session is the Claude Managed Agents self-hosted pattern in which every session gets a sandbox of its own, and it makes you the courier for the work secret. Either forward `ANTHROPIC_WORK_SECRET` into the sandbox or pass the value explicitly as `work_secret=` / `workSecret` / `WorkSecret`. The secret is what posts the session's events and reads and writes its attached memory stores. For that reason it goes to the sandbox of that one session, and never by way of an image, a shared volume or a log.